A support engineer starts each bug thread by re-explaining to Claude what the channel is for, how short to be, and where confirmed bugs go. He wants those rules to hold without repeating them.

Claude Tag's channel instructions fit: a person writes them, and Claude reads them in every new thread. They are best for the channel's purpose, what to pick up without being tagged, when to reply, tone and length, which sources to answer from, where to file things, and who to escalate to. He selects Configure under any Claude reply and writes:

```
This channel triages customer bug reports for the billing service.
When a new message contains an error ID, start a thread:
- look the error up in the monitoring tool
- link the dashboard
- propose an owner
Otherwise stay quiet unless tagged.
Keep replies under six lines; link to logs rather than pasting them.
File confirmed bugs in the tracker with the label from-chat.
```

Edits apply to new threads.